Before a hearing, a trial attorney wants to know how often a particular judge has ruled for plaintiffs, and she also needs a form agreement prepared. Neither job belongs to Westlaw Deep Research, and the `cocounsel-legal:deep-research` skill in the CoCounsel Legal plugin tells Claude where to send each one.

Analytics requests go to Litigation Analytics on Westlaw; the skill's example is "How often has Justice Scalia ruled in favor of…?" Requests for information about specific judges, attorneys, or parties go to Litigation Analytics as well. Drafting legal documents, forms, or templates goes to CoCounsel, and so do commands for the execution of tasks. Following the skill, Claude would briefly explain the poor fit, then suggest Litigation Analytics for the judge's record and CoCounsel for the agreement.